When nobody answers a permission prompt, a cloud session in a Claude Code self-hosted environment (public beta, Team and Enterprise plans) can stay stuck, and an operator may want to terminate it. The runner, which runs these sessions on your machines, helps find them by reporting, for each session, how many seconds have passed since it went idle. Labeled with `session_id` and `client_platform`, that Prometheus gauge is `claude_code_self_hosted_runner_session_idle_seconds`.